**A parsing shortcut that reasoning can break**

Grabbing item zero of a Claude Messages API response and calling it the answer is fragile. When a model such as `claude-opus-5-6` thinks, a block of type `thinking` is placed before the block of type `text`, and item zero is then the reasoning block. Python code stays correct by checking `block.type` on every item of `response.content`, where `response` is the result of `client.messages.create`:

```python
answer = ""
for block in response.content:
    if block.type == "text":
        answer += block.text
```